**Q: Our `.env` has a digest ending in `1444f94b`. Which piece of the Claude Enterprise MCP tunnel is that?**

That ending matches the tunnel client image from release 3.0.0 of the MCP tunnel stack, which was released on December 15, 2026. The image is named `tunnel-client`, and 3.0.0 shipped it at version `v0.4.9`. Compare the whole value rather than the last few characters:

```text
sha256:c2c8d7e0b49f5cd892d76e9912d87a7c543d929425637d7d2fa7a57d1444f94b
```

The other image in that release was the proxy image, `tunnel-gateway` `v1.0.0`, which had a digest of its own. On Docker Compose, the image digests in the deployment directory's `.env` file are how you work out which release you run, so check the proxy's digest as well.